The Claude for Financial Advisors plugin's rules for CAISey, CAIS's assistant, distinguish usage lines from qualifiers. A line about how the information may be used, such as that it is for the advisor's evaluation or is not advice, is not a field, and Claude puts it nowhere in what the read returns. A figure's own qualifiers are handled differently: a statement that a total is an estimate, or a value's as-of date, stays with the figure.